**Q:** Our lab keeps rebuilding the same analysis, and handing projects between people is a mess. Does Claude Science in Claude have anything for groups?

**A:** Yes, on Team and Enterprise plans. In Claude Science (beta) you can share a new analysis, or a project you moved from the standalone app, so teammates can explore your results and pick up where you left off. You can also build a pipeline once and bundle it as a plugin that teammates run on their own data.

Your admin may need to turn these features on, and they may not be available to every organization. Before sharing a moved project, add any later app work to it, because adding again doesn't work once the project has been shared.